**Suggestion accept rate**, shown to API customers on the Claude Code dashboard in the Claude Console, is a percentage. It takes the permission decisions made for Claude Code's Edit, Write, and NotebookEdit tools and reports the share that were approvals. An approval counts even when it came from a permission mode, a rule, or a hook.